**Q: I opened my cookbook draft with "We will build a research agent..." because it seemed clear and direct. That's a good first line for an Anthropic Cookbook, isn't it?**

It isn't. That exact phrase is the example of what to avoid in the cookbook-audit skill, the notebook-review instructions in the anthropics/claude-cookbooks repository. The skill calls this leading with machinery: the opening describes the thing being built before the reader knows what problem it addresses. It tells cookbook introductions to lead with the problem or the value instead, and its example of the right approach is "Your team spends hours triaging CI failures...". This follows the skill's principle of problem-first framing, which puts the problem being solved and the value delivered ahead of the machinery. Rewrite your first line around the problem your agent solves.